Years of chemistry homework-checker code carry one hard-coded line that gives Claude a fixed allowance of tokens for reasoning. The maintainer now wants to add recent models while keeping an older one for some classes, and asks whether that line works everywhere.

One line does not cover both. The Claude API's `thinking` parameter comes in two forms, and the model generation decides which to send. Opus 4.6 and later, Sonnet 4.6 and later, Fable, and Mythos 5/5.1/5.2 take the adaptive form. Older models take the enabled form with a token count `N` in `budget_tokens`. In Python:

```python
def thinking_setting(is_older_model, n):
    if is_older_model:
        return {"type": "enabled", "budget_tokens": n}
    return {"type": "adaptive"}
```

The returned dictionary goes in the `thinking` argument of `client.messages.stream(...)` in the Anthropic Python SDK. Getting the branch wrong matters on Claude Opus 5.5, Claude Opus 5.6 and Claude Sonnet 5.6, which answer `budget_tokens` with an HTTP 400.